`SMART_SUMMARY` is an AI Companion feature in the Zoom Meeting SDK for Windows. It provides an AI meeting summary, and the asset it generates is a summary document. The AI Companion guide in the partner-built Zoom plugin for Claude describes these summaries as capturing key points, action items and decisions. The current helper for Smart Summary is obtained from the AI Companion controller, where `meetingService` is the meeting's `IMeetingService`:

```cpp
IMeetingAICompanionController* aiCtrl = meetingService->GetMeetingAICompanionController();
if (!aiCtrl) return;

IMeetingAICompanionSmartSummaryHelper* summaryHelper = 
    aiCtrl->GetMeetingAICompanionSmartSummaryHelper();
if (!summaryHelper) return;
```